A small studio builds a hiking app that runs in the browser, on iPhones and on Android phones. The lead engineer wants weather maps in all three versions and asks whether help from Claude would stop at the web code, leaving the two mobile developers on their own.

It would not. The Xweather API & Maps plugin in the Claude marketplace supports working with the SDKs (software development kits) for MapsGL, one of the four Xweather products it covers. Its listing names three of them: the MapsGL JavaScript SDK, the MapsGL SDK for Apple platforms, and the MapsGL Android SDK. The web developer can use the plugin with the JavaScript SDK, the iPhone developer with the Apple-platform SDK, and the Android developer with the Android SDK, so one plugin serves the whole team.